Each time a beekeeper tests his hive-log summarizer, he pastes his Claude secret into the Python file and must remember to erase it before committing. He wants the code to be safe to commit exactly as it runs.

With the Anthropic Python SDK, the key need not appear in the code at all. The `api_key` argument of `Anthropic(...)` defaults to `os.environ.get("ANTHROPIC_API_KEY")`, so it can be omitted:

```python
from anthropic import Anthropic

client = Anthropic()
```

The suggested home for the value is a `.env` file used with the python-dotenv package, so that the API key isn't stored in source control:

```
ANTHROPIC_API_KEY="my-anthropic-api-key"
```

Writing `api_key=os.environ.get("ANTHROPIC_API_KEY")` explicitly gives the same result as leaving the argument out. The beekeeper keeps `.env` out of his commits and stops editing the script.